# Reference card: environment variables read by a Python Claude client on Azure

A Python workload that uses an Azure managed identity with the Anthropic SDK reads two groups of variables. One group locates Azure's token endpoint, and the other names Anthropic resources.

| Variable | How it is read | Purpose |
| --- | --- | --- |
| `IDENTITY_ENDPOINT` | `os.environ.get` | Token URL on App Service, Functions and Container Apps |
| `IDENTITY_HEADER` | `os.environ[...]` | Value for the `X-IDENTITY-HEADER` header |
| `ANTHROPIC_FEDERATION_RULE_ID` | `os.environ[...]` | `federation_rule_id` |
| `ANTHROPIC_ORGANIZATION_ID` | `os.environ[...]` | `organization_id` |
| `ANTHROPIC_SERVICE_ACCOUNT_ID` | `os.environ[...]` | `service_account_id` |
| `ANTHROPIC_WORKSPACE_ID` | `os.environ.get` | `workspace_id` |

When `IDENTITY_ENDPOINT` is absent, the code uses Azure Instance Metadata Service (IMDS), the endpoint on VMs and VM Scale Sets. IMDS wants `Metadata: true` and `api-version=2018-02-01`, whereas the `IDENTITY_ENDPOINT` service wants `api-version=2019-08-01`. In `api://<APP_ID>`, substitute the client ID of the app registration that represents the Claude API audience. If the resource carries several user-assigned identities, add `client_id=<IDENTITY_CLIENT_ID>` to the parameters.

```python
import os

import anthropic
import requests
from anthropic import WorkloadIdentityCredentials

AUDIENCE = "api://<APP_ID>"


def fetch_entra_token() -> str:
    if endpoint := os.environ.get("IDENTITY_ENDPOINT"):
        response = requests.get(
            endpoint,
            headers={"X-IDENTITY-HEADER": os.environ["IDENTITY_HEADER"]},
            params={"api-version": "2019-08-01", "resource": AUDIENCE},
            timeout=5,
        )
    else:
        response = requests.get(
            "http://169.254.169.254/metadata/identity/oauth2/token",
            headers={"Metadata": "true"},
            params={"api-version": "2018-02-01", "resource": AUDIENCE},
            timeout=5,
        )
    response.raise_for_status()
    return response.json()["access_token"]


client = anthropic.Anthropic(
    credentials=WorkloadIdentityCredentials(
        identity_token_provider=fetch_entra_token,
        federation_rule_id=os.environ["ANTHROPIC_FEDERATION_RULE_ID"],
        organization_id=os.environ["ANTHROPIC_ORGANIZATION_ID"],
        service_account_id=os.environ["ANTHROPIC_SERVICE_ACCOUNT_ID"],
        workspace_id=os.environ.get("ANTHROPIC_WORKSPACE_ID"),
    ),
)

message = client.messages.create(
    model="claude-opus-5-6",
    max_tokens=1024,
    messages=[{"role": "user", "content": "Hello from Azure"}],
)
print(next(block.text for block in message.content if block.type == "text"))
```

Both token requests use a five-second timeout, and `raise_for_status()` runs before the `access_token` field is read. The final line prints the first text block of the reply from `claude-opus-5-6`.